After fixing a typo-ridden skill in her legal-drafting plugin, Marisol looks around for somewhere to hand the corrected files to Anthropic. The plugin is already listed in the Claude directory, and she wants the fix to reach the listing.

For a listed plugin, the update route is a push to the branch or tag that the directory tracks for it. Marisol commits her fix and pushes it there. The directory picks up the new commit and runs the same validation and security scan that her first submission went through. The result appears as a new version on the plugin's page in the developer portal at claude.ai/directory/manage.

If she sets `version` in `plugin.json`, she raises it in the same release. Should the new version fail or be held for a reviewer, the directory keeps serving the last published one.